`ToolSearchToolRegex20251119Type.ToolSearchToolRegex20251119` is the value assigned to the `Type` property when declaring tool search in the Anthropic C# SDK for the Claude API. The assignment cannot be skipped, because `Type` must be set explicitly on the tool object:

```csharp
new ToolUnion(new ToolSearchToolRegex20251119
{
    Type = ToolSearchToolRegex20251119Type.ToolSearchToolRegex20251119
})
```

Tool search is non-beta and runs through `client.Messages.*`.